**"Command was moved to the background ... after running for 180s" in Claude Code**

This result text reports an early move to the background:

```
Command was moved to the background (ID: <id>) after running for 180s
```

It shows up in interactive Claude Code sessions for a foreground command run by a background subagent, which is an agent with its own context window handling a task in the background. Such a command can move once it has run for 3 minutes, even though its timeout has not yet been reached.